**`/net/<host>` automounts and `/add-dir` before Claude Code v2.1.261**

A `/net/<host>` automount is a location where Claude Code declines to resolve paths by design. Before v2.1.261, having the working directory on such an automount caused every `/add-dir <subdirectory>` to report that the directory "couldn't be resolved to a real location, so its skills, commands, and agents weren't loaded." In that situation nothing was wrong with the directory, and retrying the command couldn't help.